**I study tumor tissue and I'm new to using Claude connectors. What could I actually do with Owkin's HistoPLUS agent in my research?**

Owkin's listing names three uses for researchers. HistoPLUS, the agent that the Owkin connector for Claude currently powers, can be used to quantify distinct cell types. It can also be used to analyze complex spatial tumor microenvironments. The third use is hypothesis validation through cohort-level survival analysis, so that analysis operates on a cohort of cases. The material behind this work is H&E slides from the TCGA database, which the listing says HistoPLUS turns into granular, queryable insights. Among the connector's tools are `list_cell_types`, `list_cohorts` and `survival_analysis`. These capabilities are stated as Owkin's listing presents them.